Complex questionnaires that use conditional branching and validation can be built by Claude through conversation, and so can something as simple as a contact form. That claim about the range of possible forms is made in the Claude marketplace listing for the Ninout connector, the official connector for the platform behind Ask One, CREATIVE SURVEY, and Fan Fan Fan.